**Q: I'm new to the litigation-legal plugin in Anthropic's claude-for-legal repository. What does the "strategic block" of /demand-intake actually cover?**

It is a set of six further questions, numbered 9 to 14, that follow the eight core questions of the demand-letter intake:

9. Leverage and BATNA (the best alternative if no agreement is reached)
10. Downside tolerance
11. Tone posture
12. Settlement-communication posture
13. Privilege filters
14. Admission and accord-and-satisfaction risk

The core questions are asked every time. These six are asked when the skill's materiality heuristic treats the demand as material, or when you run /demand-intake with the `--full` flag.